The **Remote Control** toggle at claude.ai/admin-settings/claude-code is a server-side organization setting that an Owner turns on to allow Claude Code Remote Control. That feature connects claude.ai/code or the Claude mobile app to a session running on a user's machine. It is off by default on Team and Enterprise plans, so until an Owner enables the toggle, Claude Code shows "Remote Control is disabled by your organization's policy".